Message reads in the Safety Cases API (beta) are rate limited on Claude Platform on AWS and on Claude Models on Google Cloud (Anthropic managed). The allowance is 40 reads per minute, and it is counted for the organization. Once a minute's allowance is spent, further reads of the flagged messages listed in Anthropic's Safety Cases come back with a 429 error.